Custom tools in Claude Managed Agents, the tools your own application executes, should tolerate being run twice for the same call. Consider a tool that is halfway through its work when the client process dies: it gets executed again instead of being dropped. Any effect the tool has must be harmless to repeat for that reason. This rerun behavior applies when calls are served by the session tool runner in the Python, TypeScript or Go SDK.